**The MCP Filesystems Working Group: purpose and limits**

Model Context Protocol (MCP) servers expose content to clients through a primitive called Resources, and each resource is addressed by a URI. The MCP specification already defines the `file://` scheme as identifying "resources that behave like a filesystem". Meanwhile, agent platforms are converging on presenting services to models as filesystems. The charter of the Filesystems Working Group names these two observations as the reason for its work.

The group's mission is to align Resources with general filesystem semantics. An MCP client should then have a single interface for discovering, retrieving and modifying filesystem-shaped resources across sources, and be able to use it efficiently. The group will decide which semantics fit MCP and write one or more Extensions Track SEPs (MCP's numbered proposals) that apply them consistently to Resources.

Several boundaries shape that mission. The group extends Resources and will not add a parallel `files/*` primitive. SEP-1708, MCP Client-Brokered Filesystem Access, proposed such a method family beside Resources and closed on 23 January 2026.

A full mapping of POSIX, or of any other operating system's filesystem API, is also excluded. The group picks the semantics that suit a client-server protocol and documents the rationale for whatever it leaves out.

Finally, the group standardizes the wire format between client and server. Host-side sandbox and local-disk semantics are out of scope, and the way a host materializes resources into a filesystem for the model remains the host's concern. Authorization policy for filesystem operations is excluded too, except that the group will state where the existing MCP authorization specification applies.